**`allow_any_value` on a project tag key**

`allow_any_value` is a boolean field on `BetaProjectTagKey`, the project tag key object in the Claude Admin API for project tags (beta, for eligible Claude Enterprise organizations). It reports whether a project can be given a value that is not on the key's list of values. With `true`, a project can receive any valid value, except the key's archived listed values. With `false`, a project can receive only the key's active listed values.